The organization's default model is the recommended starting point for any Claude Enterprise user who is in doubt about which model to pick. It is the model an admin sets for new conversations. Under the "Anthropic recommended" option, that default is Claude Sonnet in chat and the unified Claude experience, and Claude Opus in Claude Code and Claude Cowork. Starting there is not a commitment, because the model can be switched mid-conversation if more depth is needed.